**Glossary of names met in the Anthropic C# SDK**

These entries cover types, members and headers that appear in .NET code calling the Claude API.

**`AnthropicException`**: the base type that all of the SDK's exceptions extend.

**`AnthropicApiException`**: thrown when the Claude API answers with an error response.

**`AnthropicIOException`**: thrown when the SDK is unable to connect to the API.

**`AnthropicInvalidDataException`**: thrown when code directly accesses a response property that doesn't match the expected type. Such mismatches are rare, and by default receiving one raises nothing until the property is read.

**`Validate`**: a method on a response that checks upfront that the response is completely well-typed. After `var message = await client.Messages.Create(parameters);`, call `message.Validate();`.

**`x-should-retry`**: a response header holding `true` or `false`. If it is present, the SDK lets it decide whether to retry, in place of the status code.

**`retry-after`**: a response header giving the pause between retry attempts. Lacking it, the SDK falls back to a short exponential backoff.

**`Items`, `HasNext`, `Next`**: the members for manual pagination, where your code handles one page of a list and then asks for the following one. On the `page` returned by `await client.Messages.Batches.List()`, the `Items` property holds the current results, `page.HasNext()` reports whether more pages exist, and `page = await page.Next();` retrieves the next.

**`IChatClient`**: an interface defined in the `Microsoft.Extensions.AI.Abstractions` library and implemented by the SDK. It lets `AnthropicClient` and `Anthropic.Services.IBetaService` be used with other libraries that integrate with those core abstractions. Tools from the MCP C# SDK (`ModelContextProtocol`) are one example, and they can be used directly.